`code_execution_20260521` is the version of the Claude API's code execution server tool that discloses the per-cell time limit in its tool description. `code_execution_20260120` adds programmatic tool calling from within the sandbox. Both changes are capability-keyed, so new and old versions are current together. Further back, `code_execution_20250825` adds Bash and file operations, while the legacy `code_execution_20250522` supports only Python.